After her homework-help feature fumbled a blank question and then a question written in all capitals, Fatima patched the prompt she sends to the Claude API for both cases, ran it four more times, and felt finished.

She has done better than a developer who tests once. Trying a prompt a few times and tweaking it for a corner case or two does improve on a single check. The application remains exposed, however, because users often do very unexpected things that the developer has not considered, and Fatima's patches cover only the two surprises she happened to meet.

The stronger route is prompt evaluation, the automated measurement of a prompt's effectiveness. Running the prompt through an evaluation pipeline scores it across a broader range of test cases, and she can then iterate on objective metrics, at the price of more work and cost.